Some prompts sent to Claude Opus 4.6 need a quick reply and others need long reasoning, and a developer may not want to set a budget by hand for each one. Letting the model decide how much to think, with effort as the steering control, is called adaptive thinking, and Claude Opus 4.6 offers it. The hand-set alternative from earlier models, extended thinking with `budget_tokens`, carries a deprecated label on this model.